**Briefing: the Acme Insurance sample manual in the Claude Cookbooks**

The Claude Cookbooks, Anthropic's GitHub repository `anthropics/claude-cookbooks`, provide code and guides for developers building with Claude. The repository's `cost_optimization` folder holds an asset, `cost_optimization/assets/policy_manual.md`, that reads like an internal company document but is sample data. It is a made-up auto claims adjudication manual for "Acme Insurance", a fictional company. Its rules, codes, deadlines and thresholds are illustrative content and do not describe real insurance policy.

Among the invented topics, the manual covers these:

- **Denial procedure.** Letters must come from a template library, and free-typed denial letters are prohibited.
- **Appeals and partial denials.** A denial may be appealed in writing within 60 days of the letter date. A partial denial letter itemizes covered and excluded amounts.
- **Fraud indicator scoring.** A rubric assigns points to each indicator present on a claim.
- **SIU referral and handling.** SIU is the manual's abbreviation for the unit that receives fraud referrals. Some triggers force a referral regardless of score, and separate rules govern what an adjuster may do afterward.
- **Examination Under Oath (EUO).** This is a formal, sworn examination of the insured by Claims Legal or retained counsel.
- **Outside coordination.** SIU is named the sole point of contact with the National Insurance Crime Bureau (NICB) and law enforcement.

Each of these rules belongs to the fictional Acme company. The 60-day appeal window, for instance, is a detail of the sample file and says nothing about any actual insurer's deadlines.